Organization-wide activity summaries for a date range come from `GET /v1/organizations/analytics/summaries` in the Claude organization Analytics API. The `/summaries` response contains per-day entries, so someone reading it works with the date range one day at a time. The object type of such a per-day entry is called `AnalyticsSingleDayActivitySummary`.